**Webhook failure versus verdict in Inference hooks**

A webhook failure in Inference hooks (Claude Enterprise organizations only) is what Anthropic registers when it gets anything other than HTTP 200 with a parseable verdict from the AI security server, the HTTPS service that allows or denies governed requests. A non-200 status is a failure, and so is an `action` value other than `allow` or `deny`. No verdict applies in that case. The organization's failure handling setting determines whether the request or file is blocked or proceeds without inspection. For this reason, a server must never use an error status to signal a deny.